A run that worked last week now halts for a developer on a crossword-hint app. She had switched to credentials from a different Claude workspace and left the rest of her Terraform configuration untouched, including the line that names the old workspace.

With the Anthropic Terraform provider (`anthropics/anthropic`, in beta) on the Claude API, the credential decides which workspace is used. The optional `workspace_id` argument doesn't choose it, and the provider stops when the two differ. She can return to a credential for the intended workspace, or update or remove `workspace_id` if the new workspace is the right one.

A single exception exists, starting with provider 0.2.0. An API key that isn't scoped to a workspace acts in the workspace that `workspace_id` names. Admin API keys are not covered by this exception.